**Q: Okay, so say I run a shop and I tell the commerce-agents merchant agent I want to shift a line that's been dragging. How big a cut is it supposed to suggest? Does it always go for a discount?**

A discount is not the default. Anthropic's pricing-promotions skill tells Claude to anchor on the goal you state, whether that is clearing a slow line, lifting margin, holding volume or filling particular dates, and to propose the smallest move that plausibly meets it. The effect is to be stated as an expectation, drawn from `demand_signal` (a value `get_pricing_context` returns) or from pace figures. When they fit, options that are not a cut come first: a shorter window, a narrower scope, or holding the price where it is.